The Scaffolds / extension row of the Tier Design table, in the social studies teacher plan of Anthropic's `k12-lesson-differentiation` skill, uses fragments of at most 25 words per cell. The Below cell names the scaffolds in play, the At cell names supports, and the Above cell names the extension and which R7 quality type it meets. Rule R7 lists four such types: new cognitive operation, historiographic or disciplinary insight, forward-standard preview, and open generative task. The Conferring move row supplies one specific prompt per tier.